**I plan to alert on `is_error` from the Workflow tool to catch fan-out problems. Good enough?**

That alert would miss most of them. In Anthropic's Python orchestration mode example for the Claude API, `run_workflow(model, raw_subtasks)` runs subtasks as parallel subagents and sets the flag in exactly one case:

```python
if not subtasks:
    return "Workflow error: no usable subtasks were provided.", True
```

That branch fires when normalizing the input leaves nothing to run. Other trouble arrives inside a result whose `is_error` is false. A subagent that raises an exception shows up as a `(subagent failed: <type>: <error>)` string in its slot, and subtasks beyond `MAX_TOTAL_SUBTASKS` are reported in a note at the top. To monitor those conditions, inspect the output text or add logging where they occur.